**Single scope challenges in MCP**

A single scope challenge is what Model Context Protocol (MCP) servers SHOULD issue when a token has insufficient scope: one `WWW-Authenticate` response containing all scopes required for the current operation. MCP authorization version 2026-07-28 (HTTP-based transports) recommends this whatever scope-inclusion strategy the server adopts. Returning one missing scope and then another on the retry forces multiple authorization round-trips and degrades user experience. A server may determine the scopes dynamically from request arguments and context, but once known they should be emitted together.